A podcast producer tapes interviews over Zoom, and guests often chat for a minute before the host presses record. She wants her production tracker to note when capture actually began, separately from when the call opened.

The Zoom WebSocket event `recording.started` is triggered when cloud recording starts. The partner-built Zoom plugin, found in Anthropic's knowledge-work-plugins repository, shows this sample `payload.object` (the event-specific data) in its WebSockets event reference:

```json
"object": {
  "id": 1234567890,
  "uuid": "abcdefgh-1234-5678-abcd-1234567890ab",
  "host_id": "xyz789",
  "topic": "Weekly Team Sync",
  "start_time": "2024-01-25T10:00:00Z",
  "recording_start": "2024-01-25T10:01:00Z"
}
```

The fields are `id`, `uuid`, `host_id`, `topic`, `start_time` and `recording_start`. The sample carries two times one minute apart, 10:00 in `start_time` and 10:01 in `recording_start`. Her tracker can store `recording_start` for the capture and label the entry with `topic`.